**Q: Are saved thinking blocks portable? I store whole Claude conversations and reload them later.**

Treat them as bound, with rules that tightened between versions. A thinking block is the part of a Claude API response that holds the model's reasoning.

On Claude Opus 5.5 and Claude Sonnet 5.5, thinking blocks are tied to the model and the conversation that produced them.

Claude Opus 5.6 and Claude Sonnet 5.6 bring three further rules. Their thinking blocks don't carry to earlier models. The blocks work only in the account that produced them or one linked to it. And the history-editing check, which concerns edits to earlier turns of the conversation, is enforced for every account. When reloading on a 5.6 model, use the same or a linked account and leave earlier turns unedited.